Grouping grader events by the task they belong to matters when a Claude Managed Agents (beta) session chains several outcomes (rubric-graded tasks) one after another. The start, ongoing and end evaluation events all share one identifier for this. An end event carries two references, as in this excerpt:

```json
{
  "type": "span.outcome_evaluation_end",
  "outcome_evaluation_start_id": "sevt_01def...",
  "outcome_id": "outc_01a..."
}
```

The `sevt_` value, in `outcome_evaluation_start_id`, becomes an empty string if an interrupt came before evaluation began. The identifier common to all three `span.outcome_evaluation_*` types is `outcome_id`.